**Q: In Claude for Manufacturing, which rate wins if there's more than one, and what do the skills do if there's none?**

Commercial rates resolve in a set order, per the plugin's `shared/secret-config.md`: an `MFG_*` environment variable first (for example `MFG_BURDEN_RATE`), then a confirmed rate, then a placeholder, which is an unconfirmed stand-in value.

With no rate on file by either route, the gaps list names the rate but never its value, and each consuming skill states its limit. `quote-build` blocks the line that the rate feeds. `daily-production-report` prices scrap only and states that downtime is unpriced. `breakdown-diagnosis` reports downtime in hours only.